**Can I reuse one GitHub Actions JWT for the whole job?**

*I write the GitHub Actions token to `ANTHROPIC_IDENTITY_TOKEN_FILE`'s path once, then run two scripts against Anthropic's Admin API. I figured a JWT is good until it expires, but only the first script authenticates.*

Expiry is not the only limit. In Anthropic's workload identity federation, where a JWT is exchanged for an access token, a JWT that carries a `jti` claim is accepted a single time by default. GitHub Actions tokens include that claim, so your first script used it up.

Write a newly issued JWT to the file before starting each process. Do the same ahead of each refresh, because the SDK or CLI refreshes its access token before expiry. If the steps are several `ant` commands, a federation profile is the better fit, as it stores the access token between them.